**The spawn prompt: team size and model**

The spawn prompt, your natural-language request for teammates in a Claude Code agent team, can state exactly how many teammates to start and which model they use. If it gives no number, Claude decides how many to spawn based on the task. Agent teams are experimental and need `CLAUDE_CODE_EXPERIMENTAL_AGENT_TEAMS=1`. This prompt fixes both values:

```text
Spawn 4 teammates to refactor these modules in parallel. Use Sonnet for
each teammate.
```